Tool calls are what Claude emits in an agent built on the Claude API, and the harness, the developer's own code, is what handles them. Claude has no knowledge of the application's security boundary, its approval policy or its UX surface. As a result, the shape of the tool calls determines what the harness can do. A call to `send_email` tells the harness which action is requested, while a bash command string does not.